**Returning auto mode to its defaults in Claude Code**

A user who wants Claude Code's auto-mode configuration back at its defaults has had a dedicated command for it since version 2.1.212. The reset is guarded by a confirmation prompt, which appears unless the `--yes` flag is passed to skip it. Run from the shell, the command is:

```bash
claude auto-mode reset
```